Where does the GitHub login go when only a helper needs it? A developer writing a firmware-changelog tool for a drone maker looked for a place to attach it to that helper's definition, since the lead agent never touches the repository.

In Claude Managed Agents, which is in beta, vault credentials belong to the session. You pass `vault_ids` once, when the session is created, and they apply to every thread. A thread is the separate event stream and conversation history in which each agent runs. With the Python SDK:

```python
session = client.beta.sessions.create(
    agent=lead_agent.id,
    environment_id=environment.id,
    vault_ids=[vault.id],
)
```

Here the vault holds the GitHub credential, and the helper's thread receives it even though the call names only the lead. When assembling vaults, go through every agent that takes part and include a credential for each MCP server any of them uses, including servers that only a subagent declares.